**`tool_addition` names an MCP server but never connects to it (beta)**

A `tool_addition` block, sent in an appended system message to add an MCP connector server mid-conversation on the Claude Messages API, identifies the server only by `mcp_server_name`. A URL or token never appears in it. Those connection details (`type`, `url`, `name` and `authorization_token`) remain in the request's `mcp_servers` list. The MCP connector's data retention terms still govern any request that uses it.

```json
{ "type": "mcp_toolset", "mcp_server_name": "calendar" }
```